At a small publishing firm, a platform engineer has inherited an application whose on/off switches all live in GitLab. The firm has set up a newer, dedicated server for them, and she needs to move the code over while keeping track of which switches exist and how each is configured.

The Unleash Feature Flags plugin for Claude Code includes a skill built for this move, named `migrate-gitlab-flags`. It migrates a codebase from GitLab Feature Flags to a modern Unleash v8 server. Part of its work is taking an inventory of the flags and their strategies, which speaks to her need to know what is there. The skill is one of two in the plugin, alongside `featureops`, and the plugin is backed by a bundled Unleash MCP server that runs on her computer.